Parentheses follow every step of the accessor path in two SDKs for the Claude Admin API, the organization management API: Java and Rust reach resources through method calls. To fetch all pages of members, Java builds its params with a builder and appends `.autoPager()`, whereas Rust (with the `admin` feature enabled) constructs them with `::new()` and appends `.auto_pager()`.

```java
client.beta().organization().users().list(UserListParams.builder().limit(10).build()).autoPager()
```

```rust
client.beta().organization().users().list(UserListParams::new().limit(10)).auto_pager()
```